Two staffing changes land on Henrik's desk at an architecture studio on the same morning. One colleague is taking over the invoices and needs different standing in the studio's Claude organization, and another has left the firm.

The Claude API handles both at one path, with the HTTP method deciding the action:

```
POST   /v1/organizations/users/{user_id}
DELETE /v1/organizations/users/{user_id}
```

Update User, the `POST`, updates a member's organization role. The `OrganizationRole` values include `"admin"`, `"billing"`, `"developer"` and `"user"`, among others. Remove User, the `DELETE`, removes a member from the organization. Henrik sends the first with his colleague's user ID and the second with the departed employee's ID.

The Organization endpoints also define an HTTP 409 error, `concurrent_membership_change`, meaning another change to the organization's members is in progress. If Henrik sees it, he should retry once that change completes.